Buffer's plugin in the Claude Marketplace lets a user ask Claude what is performing among their social media posts. Three measures are named in the listing: reactions, comments and reach. Claude can look at them in two ways, either across channels and date ranges or post by post. The user's account in Buffer, a social media planning, scheduling and analysis tool, has to be connected first.